**My IDE offers several classes named `Message` and `Model`. Which packages are the Claude SDK's?**

For the Anthropic Java SDK, `Message`, `MessageCreateParams` and `Model` all come from `com.anthropic.models.messages`. The client types sit elsewhere: `AnthropicClient` is in `com.anthropic.client`, and `AnthropicOkHttpClient`, which creates clients, is one level deeper in `com.anthropic.client.okhttp`. A basic request to the Claude API uses these imports:

```java
import com.anthropic.client.AnthropicClient;
import com.anthropic.client.okhttp.AnthropicOkHttpClient;
import com.anthropic.models.messages.Message;
import com.anthropic.models.messages.MessageCreateParams;
import com.anthropic.models.messages.Model;
```

With them in place you can call `AnthropicOkHttpClient.fromEnv()`, build a `MessageCreateParams`, choose a constant like `Model.CLAUDE_OPUS_5_6`, and store the result of `client.messages().create(params)` in a `Message`.